`stop_reason: "tool_use"` on a Claude API response means that Claude has determined that a tool call is needed. Such a response follows a request that sent a `tools` array alongside the user message. Its content includes a `tool_use` block with three things: the tool's name, a unique `id` for the call, and the structured `input` holding the arguments. In the Python SDK, with `response` returned by `client.messages.create()`:

```python
if response.stop_reason == "tool_use":
    for block in response.content:
        if block.type == "tool_use":
            print(block.name, block.id, block.input)
```